The Claude GitHub App's write permission on workflows, if your installation grants it, lets PR Steward push changes to workflow files. With that permission, a PR Steward session can push a workflow file to a new branch, and GitHub Actions can run it there with your Actions secrets. Branch rules on the default branch and release branches don't apply to that new branch. Check whether your installation grants the permission before you list a bot whose pull requests PR Steward will work on.